Seeing what went into a tool call and what came out, next to the thinking and streaming text of the same model request, is possible in the Console for a Claude Managed Agents session. The view that groups these items by model request is the transcript of the Console session viewer, open to Developers and Admins only. Its content can be copied or downloaded as JSON. Check for an active filter first, because the export is then filtered too.